**The Claude Community: an overview**

Anthropic presents the Claude Community as a place "where problem solvers think together." According to Anthropic's Claude Community page, people get involved in order to share solutions, help each other, and push the boundaries of what's possible with AI. The community operates both in person and online.

In person, the main venue is the Claude Community Event. These gatherings take place around the world and give attendees a chance to meet other people who are building with Claude. The hosts are Claude Community Ambassadors. An Ambassador is someone who builds and leads the Claude Community in their own city, and Anthropic supports them in that role. The global set of events is therefore made up of local efforts, each led by a person who has taken on the role for a particular city.

Online, one meeting place is the Claude Discord. Anthropic describes it as offering real-time help, project sharing, and active discussions with thousands of developers. A builder who cannot reach a local event can still ask questions and show work there.

The two settings serve the same stated purpose. An event hosted by an Ambassador puts people in a room with others building with Claude, while the Discord connects builders online so that they can learn from one another and share what they have made.